"Which ID do you need from me?" asks the manager of a theater's Claude-driven ticketing assistant. A contractor is making the theater's encryption key in Google Cloud, has no Claude login, and has asked for the organization's identifier.

The contractor means the Anthropic organization ID. Whoever creates a Google Cloud KMS key for customer-managed encryption keys (CMEK) needs it, because the key is labeled with it. The manager can copy it from either of two places:

- In the Claude Console: the Organization page at `https://platform.claude.com/settings/organization`.
- In claude.ai: the **Organization and access** page under **Organization settings**.

The value to pass along is the UUID alone, without the `org_` prefix. The contractor then writes it in lowercase into the label `anthropic-org-<ORGANIZATION_UUID>` and sets that label to `true`.